Halfway through a seating chart, a wedding planner learns the venue has changed and taps Pause. The agent goes quiet. The developer had expected it to ask what was wrong, and testers report the app as frozen.

Silence is the normal result in Claude Managed Agents. A `user.interrupt` event makes the agent stop mid-task, but the agent does not see the interrupt as a message. It just halts, with no text to react to and no explanation of why it was stopped.

Redirecting takes a second step. After the interrupt, the app should prompt the planner for new instructions and send them as a follow-up `user` event, for example a `user.message` reading "The venue changed to the garden pavilion; redo the chart for round tables." Both events go to `POST /v1/sessions/{id}/events`, or through `client.beta.sessions.events.send()` in the SDK.